An operations engineer lets an agent run shell commands and edit files. Her safeguard so far is a sentence in the prompt asking it to be careful, and she wants a check that runs as code every time without scripting each step of the agent's work.

Hooks in the Claude Agent SDK fit this need. A hook is a script that executes automatically on events such as before (pre) or after (post) a specific tool call; in the Claude Cookbook chief of staff example, the hooks are Python scripts. Hooks run deterministically, which suits them to validation, to guardrails such as preventing dangerous operations, and to audit trails. The agent keeps enough freedom to finish its task while the hooks hold it to safe behavior.

Following that example, she puts her script in `.claude/hooks/`, configures its trigger in `.claude/settings.local.json` and passes `setting_sources=["project", "local"]` to `ClaudeAgentOptions`.